`budget_tokens` accepts a bounded range in extended thinking, the deprecated `"enabled"` thinking type on Claude Platform. The floor is 1,024 tokens. The ceiling depends on interleaving, which means thinking between tool calls. Without it, the budget has to be less than `max_tokens`, so a value equal to `max_tokens` is already too large. With it, the ceiling is the model's context window. Going under the floor or over the applicable ceiling returns a 400 error.